The `first-run` skill, which guides a new user through the computer-use-best-practices demo in Anthropic's claude-quickstarts repository, ends by having Claude offer two follow-ups and let the user choose. One is trying the desktop tool, which moves the real mouse and keyboard, and the other is exploring the dev UIs. Claude then points to two sections of the demo's `README.md` for deeper material: "Configuration" and "Effective caching and context pruning".